Lena is the only programmer at a small publishing house. Half her week goes to routine coding chores, and the other half to clicking through the screens of an old inventory program to enter the same kinds of records.

Two Anthropic tools map onto those halves. Claude Code accelerates development workflows and handles automated development tasks, which suits her coding chores. Computer Use automates user interface (UI) interactions, which suits the repetitive clicking. Both are shown in action in "Anthropic apps - Claude Code and computer use," a section of the Claude Academy course "Building with the Claude API." The section also includes integration patterns for the Model Context Protocol (MCP), the protocol for standardized tool and resource integration.

Lena needs Python proficiency, basic JSON knowledge, and an Anthropic API key for the course, which is marked as retiring soon.